**Q: I switched to the new computer use toolset for Claude Sonnet 5.6 and still get a 400. We also send a beta header for tool streaming. Could that be related?**

Yes, if the header is `fine-grained-tool-streaming-2025-05-14`. On Claude Sonnet 5.6, combining that beta header with the `computer_toolset_20260801` toolset produces a 400 error. Take the header out of the request.

Its replacement is configured tool by tool. Add this field to every user-defined tool (a tool you define yourself) that needs the behavior:

```json
"eager_input_streaming": true
```

Confirm too that you removed the beta header belonging to the earlier computer use tool, which is part of the same move to the toolset.